**Claude Design export options**

Claude Design offers several ways to export or archive generated designs. It exports to HTML bundles, PPTX, PDF, and Google Slides. It also supports hand-off to Claude Code, which suits work that is moving to engineering, and it can send designs to supported partner tools. A team can pick whichever of these routes matches where the design goes next.